Verification and platform availability are separate hurdles for Mythos access. An organization that has been verified still has to pick a platform that serves the model. The Claude API and Claude Models on Google Cloud (Anthropic managed) both carry Claude Mythos 5.2, and its docs page is the place to check the rest. Claude Platform on AWS is absent from its listing in the docs, and the previous release, Claude Mythos 5.1, is not offered there.